Picture an application that sends Claude one-off requests, streams chat replies, and asks for structured outputs. Later it adds tool use, prompt caching, and batch processing. Every one of these features sits on the same Anthropic surface. The open-source `claude-api` Agent Skill documents that surface as the primary of two, alongside Claude Managed Agents (beta), and its name is the Messages API.